Detecting silent message thread failures on the Claude API is a counting exercise. With a healthy thread, calls after the first carry only new messages. When a continue cannot go on, the whole conversation goes out again, possibly with no error from the SDK helper. Record request bytes for each call, count the large requests that follow a conversation's opening call, and report that count alongside every timing.